**Signing off on a clean scan**

A reviewer sees that `prefix_diff.py --scan` printed nothing and wants to declare the harness ready for Claude Mythos 5.1 and preserved thinking. The result does not support that. Regex patterns recognize only the phrasings they were written for, and a harness can rewrite an earlier turn some other way. A long list of hits would be equally inconclusive, just lines to read. Comparing what consecutive Claude API requests actually contained is how edits are found, and that comparison is the pair diff.